Dealpuffin is a plugin listed in the Claude marketplace. Its one-line description there reads "Saas coupon marketplace for early adopters", where SaaS means software as a service, that is, software sold as an online subscription. The listing carries an "Add to Claude" link, and it presents the plugin as a place where promo codes and coupons for SaaS products are offered and found.